**Design note: paths and shutdown for a stdio MCP server under Claude Code**

This note is for authors of stdio servers, meaning Model Context Protocol (MCP) servers that Claude Code spawns as local processes. It covers how such a server finds its files and how much time it has to exit.

*Paths.* A server shouldn't have to rely on its working directory to locate files. Claude Code places a variable named `CLAUDE_PROJECT_DIR` in the environment of the server it spawns, and the server reads it from inside its own process. Node code uses `process.env.CLAUDE_PROJECT_DIR`, and Python code uses `os.environ["CLAUDE_PROJECT_DIR"]`.

*Shutdown.* When Claude Code disconnects the server, for example as the session ends, it signals the process, waits briefly, and then forces it to stop. The sequence depends on the platform:

| Platform | First step | If the process keeps running |
|---|---|---|
| macOS and Linux | `SIGINT` | `SIGTERM` 100 milliseconds later, then `SIGKILL` after a further 400 milliseconds |
| Windows | Claude Code closes the server's stdin | The server's process tree is ended 300 milliseconds later |

*Consequences.* Any server that saves state or removes lock files at shutdown has to handle the signal for its platform and complete that work within the window. On macOS and Linux, the two waits add up to 500 milliseconds between `SIGINT` and `SIGKILL`. A Windows server has 300 milliseconds, counted from the moment stdin closes. A server meant for all three platforms needs cleanup that starts on the macOS and Linux signals and also on the closing of stdin, and the Windows figure is the tighter budget to design for.